The `cease-desist` skill of the `ip-legal` plugin (`anthropics/claude-for-legal`) defines two hand-offs after triaging a received letter in `--receive` mode. If the recommendation is to respond firmly, Claude offers to chain into `/ip-legal:cease-desist --send`, pre-populated with the response context. If the recommendation is instead to pre-empt with a declaratory judgment (DJ) action or a TTAB cancellation, Claude does not draft it and escalates to outside counsel according to the IP litigation row of the user's practice profile.